A Claude Code self-hosted runner that fails a session and then refuses sessions until restarted may have found a modified file in its on-disk copy of the host config. The runner checks each file of that copy, stored in a directory it owns under `--base-dir`, against a digest held in memory whenever a session starts. This checking is the behavior of `disk` mode, the default value of `--host-config-snapshot`, a flag that needs Claude Code v2.1.271 or newer. It applies to self-hosted environments, a public beta for Team and Enterprise plans.